**Q: curl example for getting a project document's metadata from the Claude compliance API?**

Set `DOCUMENT_ID` to the document's tagged ID (for example `claude_proj_doc_abc123`) and `ANTHROPIC_COMPLIANCE_API_KEY` to your compliance API key, then run:

```bash
curl https://api.anthropic.com/v1/compliance/apps/projects/documents/$DOCUMENT_ID/metadata \
    -H 'anthropic-version: 2026-10-21' \
    -H "Authorization: Bearer $ANTHROPIC_COMPLIANCE_API_KEY"
```

This sends a GET request to the Claude API's Get project document metadata endpoint. The compliance key travels as a Bearer token in the `Authorization` header, and the `anthropic-version` header is set to `2026-10-21`. A successful 200 response is JSON describing the document, with fields like `filename`, `md5` and `size_bytes`, and without the document's text.